Half an hour into a terminal session with his coding assistant, Dmitri, a backend developer now asked to adjust a web form, decides he would rather continue in a windowed app. Starting over would mean explaining the whole task again.

Claude Code has a command for this. In a session started from Claude Code in the CLI (the command-line interface), he runs:

```
/desktop
```

The command brings his full session context into the Claude Code desktop app, so he can pick up where he left off. Anthropic announced `/desktop` on February 20, 2026, as part of a set of updates under which sessions move with the user. The same release let the desktop app start dev servers and preview a running app, which suits Dmitri's work on the form.